**Every Claude Tag API call returns `404`**

When all requests to the beta Claude Tag API (Claude Enterprise organizations only) come back as `404`, whichever endpoint is called, check the request headers. The API behaves as if its endpoints weren't there unless the request includes the beta header. The SDK and the `ant` CLI add it for you, while a cURL request must include it explicitly. The header to look for is:

```
anthropic-beta: experimental-claude-tag-2026-10-21
```